**Organization-level export on claude.ai**

An organization-level export is the only claude.ai export that includes file contents, meaning the files uploaded to a project's knowledge and the files attached to conversations. Only a workspace owner can request one. A member's own export, the kind used to import personal history into Claude Desktop on third-party (3P), never contains those file contents.